# Worked Example: Box for a Mixed macOS and Windows Claude Desktop Fleet

An IT team runs Claude Desktop on third-party inference on both Macs and Windows PCs and wants Box available to everyone. Each device supplies the Box OAuth client secret through a client secret helper script, and an Enterprise Admin Console entry has room for one script path, so the team needs two scripts and two entries.

On Macs, an executable file at `/opt/corp/bin/box-mcp-secret`:

```bash
#!/bin/sh
printf '{"clientSecret":"%s"}' "YOUR_BOX_CLIENT_SECRET"
```

On Windows, `C:\Program Files\Corp\box-mcp-secret.cmd`:

```bat
@echo off
echo {"clientSecret":"YOUR_BOX_CLIENT_SECRET"}
```

Both versions expose the secret to whoever can read the file. On devices with a secret store or vault CLI, the team has the script read it from there instead.

Next come the managed MCP server entries, which differ in name and script path:

| Field | Mac entry | Windows entry |
| - | - | - |
| **Name** | `Box-macOS` | `Box-Windows` |
| **Client secret helper script** | `/opt/corp/bin/box-mcp-secret` | `C:\Program Files\Corp\box-mcp-secret.cmd` |

Shared values are **Transport** **Streamable HTTP**, **URL** `https://mcp.box.com`, **OAuth** **Bring your own client**, the **Client ID** generated in the Box Admin Console, and **Authorization server** `["https://api.box.com"]`. A single-OS fleet would use one entry named `Box`.

Finally, the team sets per-group permission policies. The Mac group's policy selects `Box-macOS`, the Windows group's selects `Box-Windows`, and each also selects whatever other servers that group needs. Every employee goes into exactly the group for their operating system, since membership in both groups, or in neither, delivers both entries.